An engineering manager is deciding whether an automated status bot would flood her team's on-call channel. She wants to see a realistic week of its behavior before trying one. Anthropic's GitHub repository anthropics/oncall-kit includes such a sample in `examples/run1-webshop/weather-week.md`. The file is an excerpt from the cycle log of a checkout "weather" routine, a recurring job that judges system health and decides whether to post a status update. Each line records a time, what the routine found, and whether it posted or skipped. Over the week, which includes a live incident, it posts six times.

She should read the log as an illustration only. It is marked as a fictional example artifact, and the web shop, the incident INC-371 and the people in it are made up. Its value is in showing when the routine speaks and when it stays quiet.